Acceptance criteria, designed in Step 05 of Anthropic's forward deployed engineering (FDE) playbook, are everything approvers will judge an agent on. They cover six areas:

- Accuracy targets and how they are measured, including sampling coverage and regression testing
- Critical errors
- Human-in-the-loop checkpoints on high-risk or irreversible actions
- Entitlements: what the agent can read, what it can write to, and what stays human-only
- Interaction: triggers, where users see output, and how they escalate or override
- Leading and lagging business metrics, and how each is baselined